The QuickDesign skill (anthropics/claude-plugins-community) gives Claude a captioning rule for banana edits, the Nano Banana image edits that serve as references for video. After every such edit destined for Seedance, Claude pauses, surfaces the image and writes one short caption saying what it sees, for example "mom standing center, phone in selfie pose, mural behind". The caption lets the user verify that the image matches their intent without having to re-derive Claude's interpretation.